**Conveying the reasoning behind a good response, beyond its format**

A prompt author usually wants Claude to grasp why a response is good as well as what shape it takes. A bare sample input and sample output do not state that reasoning, so each example should come with a short explanation of what makes its output ideal, such as being well-structured or fitting the stated goals. This practice in one-shot and multi-shot prompting is called adding context to examples.